**Q: In the Claude Cookbook financial Skills pipeline, is "Average per document" output tokens only?**

No, it counts input and output tokens together. The notebook "Claude Skills for financial applications" (October 15, 2025, Anthropic Python SDK) accumulates usage in a dictionary named `pipeline_tokens`, which has `"input"` and `"output"` keys. Its pipeline summary adds the two and integer-divides the sum by 3:

```python
print(f"Average per document: {(pipeline_tokens['input'] + pipeline_tokens['output']) // 3:,}")
```

The 3 is hard-coded because the pipeline produces three documents with Claude's Skills: an Excel analysis, a PowerPoint summary and a PDF report. If you adapt the pipeline to produce a different number of documents, change that divisor. The `//` operator drops any remainder, so the average prints as a whole number.